**I'm building a little admin page for Zoom accounts. How do I handle one person's settings, permissions and profile photo?**

Three paths in the Zoom Users API cover this, according to the Zoom plugin's reference in Anthropic's knowledge-work-plugins repository. Settings are read with GET and changed with PATCH. Permissions are read with GET, the only method listed for that path. A profile picture is uploaded with POST and deleted with DELETE. The names on the right are operation IDs.

```
GET     /users/{userId}/settings      userSettings
PATCH   /users/{userId}/settings      userSettingsUpdate
GET     /users/{userId}/permissions   userPermission
POST    /users/{userId}/picture       userPicture
DELETE  /users/{userId}/picture       userPictureDelete
```

Note that `userPermission` is singular even though the path ends in `permissions`.